Noor's desktop assistant saves each server's tool menu and discards it on a timer she picked by guesswork. She wants the server itself to say when the saved copy has gone stale.

Two Model Context Protocol (MCP) proposals cover this together. SEP-2549 specifies an explicit invalidation signal: a TTL (time to live) advertised by the server, plus `notifications/*/list_changed` messages. SEP-2567 (created 2026-03-11, Final) supplies the precondition. It states that clients can cache list endpoints such as `tools/list` when the results depend only on the server deployment and the authenticated principal. The SEP-2549 caching model is sound only if a list does not also vary per session, and SEP-2567 ensures that by removing sessions.

Noor can keep a list per server deployment and authenticated principal, then refresh it when the TTL expires or a change notification arrives. The current MCP specification holds the authoritative requirements.